**`compaction` and `thread` can't share a request**

`compaction` is the parameter that asks for compaction on demand. On `POST /v1/messages` it is refused whenever the same request has the `thread` field, and the response is a 400. That field belongs to message threads, a beta (header `message-threads-2026-08-12`) in which the Claude Messages API briefly stores a conversation so that later requests carry only the new messages. The restriction goes beyond this one parameter: threads support no compaction of any kind. Because a thread is append-only, a shorter history means starting another thread from a summary written in your own code.